Tenants write to a property management portal however they like. One message rambles from a neighbor's dog to a leaking ceiling, and another is a pasted email chain. The portal's developer has spent weeks hand-crafting input signals for a classifier, and it still stumbles on these messages.

That hand-crafting is called feature engineering. Traditional machine learning models require a great deal of it, and they often struggle with unstructured data. Complex, unstructured text is an indicator for using Claude instead. Claude's language understanding lets it classify a ticket accurately from its content and context, without relying on strict ontological structures (rigid formal schemes of categories and their relations). The developer can write a classification prompt with well-defined categories, send tenant messages to Claude through the Claude API, and check the results against past tickets.